**Q: Only three assistants should be able to create calendar events via the remote Microsoft 365 connector. Everyone else reads. How?**

Use per-user consent in Microsoft Entra, which needs at least the Cloud Application Administrator role. For the remote connector in Claude Desktop on 3P, keep the read scopes approved for the tenant and revoke every write scope for the tenant.

Then follow Microsoft's "Grant consent on behalf of a single user" procedure for each assistant. Use `07c030f6-5743-41b7-ba00-0a6e85f37c17` as the client application, Microsoft Graph as the resource, and the needed write scopes, such as `Calendars.ReadWrite`, as the permissions.

If a user already has a grant for the connector app, **M365 MCP Server for Claude**, on its **User consent** tab, update that grant. Microsoft's script creates a new grant and assumes none exists.